**Q: Our Claude API code sends `mcp-client-2026-09-15` for the MCP connector. We're porting it to Microsoft Foundry and Claude Platform on AWS. Headers are identical everywhere, right?**

They aren't. For Messages API requests that use the MCP connector (the beta feature for remote Model Context Protocol servers), Claude Platform on AWS and Microsoft Foundry require either `mcp-client-2026-11-21` or `mcp-client-2025-11-20`. Your current value, `mcp-client-2026-09-15`, is not listed for those two platforms. It appears for the Claude API and for Claude Models on Google Cloud (Anthropic managed).

Change the header to one of the two listed values as part of the port. Both `mcp-client-2026-11-21` and `mcp-client-2025-11-20` are listed on all four platforms, so either can serve as the one value in shared code.